Andrew Keller, a senior economist, was quoted in Anthropic's September 16, 2026 announcement that Claude Cowork and chat were merging. He said: "I could have Claude pull up [my legal research database], and it would pull all the cases, read them, figure out which other cases I might need, download them, and store them in a folder for my personal review."